**Am I right that the Onfire connector lets Claude work with datasets, including downloading one? And what else is in the tool list besides the prospecting and company tools?**

Yes, the Onfire connector for Claude lists four dataset tools, and one is named for downloading: `list_datasets`, `describe_dataset`, `query_datasets` and `download_dataset`. Six further tools appear on Onfire's Claude marketplace listing. Two have tenant in their names, `get_tenant_settings` and `get_current_tenant`. The other four are `describe_onfire_schema`, `ask_onfire`, `load_onfire_guide` and `resolve_insights`. All ten belong to the connector for Onfire, an AI revenue-intelligence platform for go-to-market work aimed at technical buyers, alongside tools such as `ai_prospecting` and `account_research`.